**Finding out which models the Claude API offers**

A developer who needs to know which models can be used through the Claude API can ask the API itself. One GET request returns the available models, and because newer releases come ahead of older ones, the most recently released models sit at the top of the results. The endpoint that does this belongs to the Models API and is called List Models, reached at `GET /v1/models`.